The SDK-rendered approach of the Zoom Meeting SDK for Windows, in which the SDK draws video and the app arranges it, relies on a short list of key APIs named in the Zoom plugin's Meeting SDK (Windows) skill. They cover the custom UI manager, the video container, and the video elements inside the container:

```
CreateCustomizedUIMgr() / DestroyCustomizedUIMgr()
ICustomizedUIMgr::CreateVideoContainer() / DestroyVideoContainer()
ICustomizedVideoContainer::CreateVideoElement()
IActiveVideoRenderElement::Start() / Stop()
INormalVideoRenderElement::Subscribe(userId)
IVideoRenderElement::SetPos(RECT) / Show() / Hide()
```

The element interfaces come in active, normal and general forms.